Beatriz is an Owner of her consultancy's Claude organization. Client channels in Slack all start with `client-`, and she wants one bundle of access on all of them. A Claude Tag channel rule attaches a bundle by channel-name pattern, and only an Owner can add one.

Under **Claude's access** at `claude.ai/admin-settings/claude-tag`, she can start from the **Channels** tab: select **Add**, then **Add a channel rule…**. In the dialog she chooses all workspaces or one workspace under **Applies to**, enters `client-*` as the **Channel name pattern**, picks the **Bundle**, and selects **Add**. The rule's page opens.

Alternatively, she can open the **Advanced** tab of the **Slack** page or of a workspace's page and find **Auto-join channels** under **Channels**. Each row is one pattern. She selects **Add bundle** on the pattern's row, using **Add pattern** first if `client-*` isn't listed.